Ahead of a budget review, a finance lead at a furniture company asks the marketing team some blunt questions. How much ad money is being wasted, what does each sale and each click cost, and what comes back for every dollar spent?

Adspirer Search Ads, a Claude marketplace plugin for Google Ads and Microsoft Advertising (Bing Ads), lists features that line up with those questions. It includes wasted-spend audits, which look for money that produces nothing. It includes ROAS, CPA and CPC reporting: ROAS is return on ad spend, CPA is cost per acquisition, and CPC is cost per click. It also includes Quality Score diagnostics, which examine the ad quality rating of that name. The waste question maps to the audit, and the cost and return questions map to the three reported metrics.